**I keep seeing "Lead" for some MCP groups and "Facilitator" for others. Are those separate jobs, and is there just one per group?**

"Facilitator" is the name that Interest Groups use for their Leads. Under SEP-2149, the Model Context Protocol's group governance proposal (created 2025-01-15, Final), each MCP group has one or more Leads, so a group isn't limited to a single person in the role. A Working Group, which produces deliverables such as code, calls them Leads. An Interest Group, which focuses on discussion and knowledge-sharing, calls them Facilitators. The two share a common set of requirements, and Working Group Leads carry an additional time commitment. SEP-2149 records the design as accepted and doesn't reflect later changes.